**Finding auto mode denials and classifier rules in Claude Code**

If auto mode in Claude Code recently denied something and you want to look at it, or if you want to read or change the rules of the auto mode classifier, both tasks start with the `/permissions` command. Recent denials are available for review in its interactive dialog, and the classifier rules sit on the dialog's **Auto mode** tab, which supports both viewing and editing.